The Interior Design AI plugin, found in the Claude marketplace, makes a specific claim about how its room plans are produced. According to its listing, they are "composed without a generative media model." The plans in question are top-down furniture layouts with a style palette, built from a room brief and saved to the user's MegaScenes library.